# Worked Example: Answering "Is This Okay?" About a Vendor Contract

Suppose an in-house team uses the commercial-legal plugin from Anthropic's claude-for-legal repository. Claude has reviewed a vendor agreement with the plugin's `vendor-agreement-review` skill, and a colleague asks in a channel, "is this okay?"

**Choosing the format.** The skill offers a full review memo, a Slack-sized summary and a redline document. The memo is the default, and the redline is produced only when the user requests one. A quick channel question is the case the summary exists for, so the reply is two lines and a link, following this template:

```
[Counterparty] [type] — NEEDS WORK. 1🔴 (uncapped liability §8.2), 2🟠. Full review: [link]. Needs [GC] approval.
```

**Reading the reply.** It opens with who the vendor is and what kind of agreement this is. The verdict here is "NEEDS WORK". The counts show one red issue, uncapped liability in §8.2, and two orange ones. A link to the full review and the required approval finish the message.

**What stands behind it.** Several items on the skill's pre-delivery checklist bear on this reply. The split between red and orange reflects the rule that risk levels be calibrated so that not everything is rated Critical. The approval slot must hold a named approver, because a bare "escalate to legal" fails the check. In the linked review, the §8.2 issue and both orange issues each need specific replacement language. Claude must also have considered whether the vendor is a big company or a startup, since that affects which points are worth fighting over.